**How should my parser handle attachments in local session messages?**

*I wrote branches for `image` and `document` blocks, expecting base64 data from the Claude Compliance API. They never fire on Claude Code transcripts.*

They won't fire, because the local session messages endpoint doesn't return images, PDFs, or other binary or structured blocks. Each one is swapped for a `text` block reading `[<block type> content not shown]`, with `truncated` set to `true`. An image, for example, arrives like this:

```json
{
  "type": "text",
  "text": "[image content not shown]",
  "truncated": true
}
```

The placeholder tells you which block type was there, and the content itself is absent from the transcript. This applies to local sessions, the ones that run on users' machines, for Claude Enterprise organizations.